# Decision guide: a personal or an organization design system in Claude Desktop on 3P

Claude Desktop on third-party (3P) offers two ways to give Claude a design system, the folder of colors, type, logos, and rules that it uses for designs and slide decks. Design systems require version 5.11492.0 or later.

**Only one person needs the brand: add a folder.** The user goes to **Settings > Design systems**, clicks **New design system**, selects **From a folder**, picks a folder that has `README.md` at its top level, and confirms. Versions before 20.10192.0 skip the **From a folder** choice and show the folder picker straight away. The title comes from the folder's name. From version 20.10192.0, the user can also ask Claude to change this design system in a chat, a task, or a Code session running on the computer.

**The whole organization needs the brand: publish a plugin.** An admin puts the design system in a plugin marketplace, such as a Git repository, and makes a separate plugin for each design system. In an example repository, `.claude-plugin/marketplace.json` sits at the root, and the plugin folder `acme-design-system/` holds `.claude-plugin/plugin.json` and `design-system/`. That last folder name must be exact, and it contains `README.md`, `tokens.json`, `tokens.css`, `fonts/`, and `assets/`.

**Users shouldn't update or remove the brand files: publish a plugin.** Users can neither update nor remove an organization's design systems, which Settings labels **Org default** or **Organization**.

**Both needs exist: use both kinds.** A user can have personal and organization design systems together and pick their own default. On a request for a design or a deck, Claude applies the default or the design system that the user requests.